`ANTHROPIC_ENVIRONMENT_KEY` is used twice when a Python `EnvironmentWorker` serves a self-hosted Claude Managed Agents (beta) environment: as the client's `auth_token` and as the worker's `environment_key`. Your code reads it, along with `ANTHROPIC_ENVIRONMENT_ID`, from `os.environ`. Running the worker as a task lets `SIGINT` and `SIGTERM` cancel it, and suppressing `asyncio.CancelledError` keeps that cancellation from raising.

```python
import asyncio, contextlib, os, signal
from anthropic import AsyncAnthropic
from anthropic.lib.environments import EnvironmentWorker

async def main() -> None:
    environment_key = os.environ["ANTHROPIC_ENVIRONMENT_KEY"]
    environment_id = os.environ["ANTHROPIC_ENVIRONMENT_ID"]
    async with AsyncAnthropic(auth_token=environment_key) as client:
        worker = EnvironmentWorker(
            client, environment_id=environment_id, environment_key=environment_key
        )
        task = asyncio.create_task(worker.run())
        loop = asyncio.get_running_loop()
        for signum in (signal.SIGINT, signal.SIGTERM):
            loop.add_signal_handler(signum, task.cancel)
        with contextlib.suppress(asyncio.CancelledError):
            await task

asyncio.run(main())
```